**Importing GitHub file copies to an organization's server**

An import of your Cowork work to your organization's server takes along the project's GitHub file copies that nobody has changed, as ordinary files. Without an import, the copies remain on your computer and Claude Desktop doesn't tell you. A repository's copies also stay local if not all of them fit, if you've shared the project there, or if Claude Desktop signs in to the server with a shared key and not as you; in those three cases the app names the repository. This applies where the organization deploys Claude Desktop with its own model provider and the GitHub connector.